**Tool descriptions in a directory connector**

A tool description, the text attached to each tool in an MCP connector, should be narrow and accurate when the connector is submitted to Anthropic's directory. It should state precisely what the tool does and when to invoke it. Matching the tool's actual behavior is mandatory, so a description that claims one thing while the tool does another falls short. The text is there to describe the tool, and it shouldn't tell Claude how to behave.